A restricted runner pool is one example of the channel settings that an organization owner manages in claude.ai, and certain such settings block removal through the Claude Tag API (beta, Claude Enterprise organizations only). The request removes nothing and returns `400` with no `error_code`; ask an organization owner to remove the channel in claude.ai. A Slack group direct message produces the same `400` without an `error_code`, and the right move there is to skip it. Every organization is subject to both cases, with Claude on or off.